An engineer maintains a Claude-powered shipment-tracking assistant. He would like an automated loop to raise its eval score, but he worries that it will edit the carrier lookup code, which another team owns.

The plan step of the `/claude-api hillclimb` workflow, which repeatedly changes an app and reruns a fixed eval, answers that worry with a scope table. It has two columns, "will change" and "won't touch," and he approves it before any file is edited. His could read:

| will change | won't touch |
|---|---|
| system prompt | carrier lookup code |
| tool descriptions | `effort` setting |

One glance should tell him exactly which files and knobs are in play. If the lookup code appeared in the left column, he would catch it before the first round.